The global prefix of a cache-friendly Claude API prompt is the opening stretch made of content that never changes. That content goes early, before any `cache_control` breakpoint, which is the marker that ends a cached portion. Content that varies by session is placed after the global prefix and cached per session. Under prefix matching, this arrangement keeps a session's differences from invalidating the unchanging text ahead of them.